A conference organizer is putting together a panel on AI in corporate finance and wants the words of a senior finance executive who has seen the technology in live use. Sharon Yeshaya, Chief Financial Officer of Morgan Stanley, spoke in Anthropic's December 18, 2026 article on the firm's work with Claude. "We're no longer talking about what AI might do. We're seeing it work in production, tackling some of the most time-consuming work in Finance," she said. She added that, together with Anthropic, the firm was putting the expertise of its controllers, the staff who investigate records that don't match, to work in an entirely new way. She named three effects: solving problems faster, strengthening controls, and giving people more time to focus on judgment and insights.